A knowledge manager at a consulting firm has collected about 260 house procedures and wants Claude to have them inside Word and Excel. The firm runs Claude for M365, the Claude Office add-ins, through Amazon Bedrock, one of the third-party deployment paths.

A bootstrap endpoint is the way to distribute them. It is an address (`bootstrap_url`) that the add-in calls for configuration, and its response can include a `skills` array of admin-provisioned skills. The add-in keeps the first 200 skill names, in array order, and no setting raises that number. Skills that users upload and built-in skills are not counted in the 200.

With 260 different names, the last 60 in the array are dropped. The manager should rank the procedures and have the endpoint list the most important skills first.